All the key rings at a plumbing-dispatch startup live in one Google Cloud region picked long ago. Now the team wants its own key to encrypt data for its Claude job-summary feature, and an engineer assumes they will be forced into a different region.

They won't be. Customer-managed encryption keys (CMEK) for Claude work with a Google Cloud KMS key in any Cloud KMS location, so the current region is acceptable and an existing key ring can be reused. Location does affect latency: `us-east5` or `us-central1` gives the lowest. If the team prefers that, it creates a key ring in one of those two locations and makes the key there, passing the same `--location` value to every later key command:

```bash
gcloud kms keyrings create <your-keyring-name> \
  --project=<your-project-id> \
  --location=us-central1
```